Limiting Claude Tag to @-mentions in Slack doesn't rule out every unprompted reply. Inside a thread that Claude has already joined, it can respond without being mentioned. A person's messages in a code channel, meaning a channel started from a parent channel, get replies without a mention too. Otherwise, an @-mention from a person is the trigger. The Claude Tag API, in beta for Claude Enterprise organizations, expresses this mode as a `reply_mode` of `{"type": "mention_only"}`.